**Specification: the budget indicator in an operator console for Claude Managed Agents**

The console shows whether a Claude Managed Agents session has hit its budget, the hard cap on list cost (consumption priced at public list rates). The requirements follow.

*R1. Source of the "paused at budget" state.* The console shall use `stop_reason: budget_reached`, or a 400 returned for a `user.message` at the cap. It shall not infer the state by comparing `list_cost` with the cap. The reported figure is rounded to the nearest cent and may be off by up to half a cent either way, while enforcement compares exact amounts. A session showing $10.00 against a $10.00 cap may still be working.

*R2. Controls at the cap.* The message box is disabled, because an event that starts new work is rejected with a 400. Controls for settle events, which resolve work in progress, stay enabled: `user.tool_confirmation`, `user.tool_result`, `user.custom_tool_result` and `user.interrupt`.

*R3. The interrupt button.* When all threads are paused at the cap, the platform accepts a `user.interrupt` and ignores it. The console shall not wait for that event to show up in the event list, since it never does.

*R4. Multiagent sessions.* All threads draw on one shared budget, have no caps of their own, and pause independently. A session-level `requires_action` does not prove that no thread has reached the cap: a pending tool ask outranks it, so one thread can be at `budget_reached` while the session reports `requires_action`. The console shall present the ask for a normal answer.

*R5. Removal.* On a `session.updated` event that carries `budget: null`, the console shall mark the session as uncapped. The platform sends no dedicated removal flag.